**"Report after every three tool calls" is no longer the approach**

A harness written for Claude Opus 4.5 might count tool calls and demand a status message on every third one. After a move to Claude Opus 5.6, prompting is the better route than a fixed schedule, and the same advice covers code from Claude Opus 4.6 and 4.1. During long agentic tasks the newer model produces these messages itself, so ask for what you want in the prompt. The behavior is known as progress updates.